**Python: how do I make one request on a linked customer's bill? Do I put their token in `ANTHROPIC_API_KEY`?**

No. With Claude Platform Linked billing (Claude Platform OAuth, beta), the customer's OAuth access token is the client's authentication token, passed as `auth_token` in the Anthropic Python SDK. `ANTHROPIC_API_KEY` should be unset wherever you use such a token.

```python
if not customer_access_token:
    raise RuntimeError("No access token for this customer")

client = anthropic.Anthropic(auth_token=customer_access_token)

message = client.messages.create(
    model="claude-opus-5-6",
    max_tokens=1024,
    messages=[{"role": "user", "content": "Hello, Claude"}],
)
```

Keep the check at the top. When your lookup finds no token for the customer, stop before constructing the client, because the SDK, given a null token, might fall back to your own credential and bill you.